**Q: Why does the Claude Security plugin stop and ask me for a go-ahead before an attack surface analysis? Can I get past that prompt?**

The confirmation exists because of the cost. In the Claude Security plugin for Claude Code, an attack surface analysis can take one to two and a half hours and uses many tokens, so it asks you to confirm before it starts anything. You can answer in advance by accepting the cost in the request itself. A request like this one does it:

```
run an attack surface analysis; I understand it takes long and uses a lot of tokens
```

Because that wording already acknowledges both the running time and the token use, it serves as your answer to the confirmation.